**Q: I'm building an MCP integration and want it to feel frictionless. Can it access data and run operations in the background without bothering the user?**

Not without the user's consent. The first key security principle of the Model Context Protocol (MCP), User Consent and Control, says that users must explicitly consent to all data access and operations, and must understand them. Users must also retain control over what data is shared and what actions are taken.

The principle gives you a design direction too: implementors should provide clear UIs for reviewing and authorizing activities. Put your effort into making that review and authorization interface clear, so that people can see what your integration will access or do and decide on it.